**I'm new to auto mode. Did Claude Code ever do anything about it catching attempts to ship a whole repo's contents somewhere else?**

Yes. Auto mode relies on a classifier that evaluates actions, and Claude Code 2.1.154 improved that classifier's detection of data exfiltration, particularly bulk transfers of repository contents. The changelog describes this as an improvement in detection. VS Code users saw a separate auto mode change in the same release: the mode no longer required the bypass-permissions setting in order to appear in the mode picker. A dismissable notice on the new-session screen also explained auto mode the first time it was active.